A data analyst at a publishing house fetches a group's roster and loops over the parsed JSON as if it were a list of people. Her loop prints three field names and no email addresses.

The Claude API's List Compliance Group Members endpoint, `GET /v1/compliance/groups/{group_id}/members`, returns an object with three top-level fields. `data` is the array of group member objects. `has_more` is a boolean that says whether more records exist. `next_page` is a string or null, the token for retrieving the next page.

```json
{
  "data": [
    {
      "created_at": "2025-03-12T18:22:41.123456Z",
      "email": "jane.doe@example.com",
      "updated_at": "2025-03-14T09:05:17.456789Z",
      "user_id": "user_01WxYzAbCdEfGhJkMnPqRsTu"
    }
  ],
  "has_more": true,
  "next_page": "cGFnZV90b2tlbl9leGFtcGxlXzE3MzQ1Njc4OTA="
}
```

She should loop over `data`, and her code should accept a null `next_page`.